"Who is running which server, at which version, from which source?" An administrator can keep a current answer to that question without surveying users. The information comes from the configuration files of Model Context Protocol (MCP) clients, and every platform keeps those files in a known place. Having endpoint management tooling gather them on an ongoing basis gives the organization a continuous inventory of its local MCP servers.